**`client.files` across Python, TypeScript and Ruby**

`client.files` is the stable Files API namespace in three Anthropic SDKs that share the same spelling: Python, TypeScript and Ruby. All three name the beta namespace `client.beta.files` and accept beta names in `betas`. They differ only in the release where the beta namespace stopped sending the old `files-api-2025-04-14` header:

| SDK | Release |
| --- | --- |
| Python | 1.2.0 |
| TypeScript | 0.122.0 |
| Ruby | 1.67.0 |